Two founders making a recipe scaling app for iPhone are unsure how it should prove its right to call Claude. One prototypes daily; the other hasn't decided whether they will run a server at launch.

In Claude for Foundation Models, the beta Swift package that brings Claude to Apple's Foundation Models framework on the OS 27 betas, the credential goes in the `auth:` parameter of `ClaudeLanguageModel`. It has three options. `.apiKey` is for iterating during development. `.appAttest` ships the app with no back end. `.proxied` sends requests through a back end they operate.

```swift
// Development
ClaudeLanguageModel(name: .sonnet5, auth: .apiKey("YOUR_API_KEY"))

// Release without a server
ClaudeLanguageModel(name: .sonnet5, auth: .appAttest(clientID: "clid_..."))

// Release through their own server
ClaudeLanguageModel(
  name: .sonnet5,
  auth: .proxied(headers: ["X-App-Token": "..."]),
  baseURL: URL(string: "https://api.example.com/claude")!
)
```

They can prototype with a key now and must move to one of the other two before release, since anyone can extract a key from a shipped app.